Files API billing on Claude Platform distinguishes between handling a file and having Claude read it. The file operations (upload, list and delete) are free. A charge appears when a Messages API request references the file by `file_id` and its content is used in the message; that content is billed as input tokens. A file that is uploaded, listed and then deleted without ever appearing in a message produces no charge from those three operations.